# Which List Models request fits your platform?

The beta List Models method returns the Claude models available for use in the API. The request ends in `/v1/models` and can carry `anthropic-version: 2026-10-21` on all three platforms below; the host, the credentials and the place where a workspace is named are what differ.

**If you call the Claude API with an API key,** send the request to `api.anthropic.com` and pass the key as a bearer token:

```bash
curl https://api.anthropic.com/v1/models \
    -H 'anthropic-version: 2026-10-21' \
    -H "Authorization: Bearer $ANTHROPIC_API_KEY"
```

**If you use Claude Platform on AWS,** the host contains your AWS region. Authentication is an AWS SigV4 signature, which curl computes from your access key pair, plus a session token header. The workspace travels in the `anthropic-workspace-id` header:

```bash
curl https://aws-external-anthropic.$AWS_REGION.api.aws/v1/models \
    -H 'anthropic-version: 2026-10-21' \
    --aws-sigv4 "aws:amz:$AWS_REGION:aws-external-anthropic" \
    --user "$AWS_ACCESS_KEY_ID:$AWS_SECRET_ACCESS_KEY" \
    -H "x-amz-security-token: $AWS_SESSION_TOKEN" \
    -H "anthropic-workspace-id: $ANTHROPIC_AWS_WORKSPACE_ID"
```

**If you use Google Cloud (Anthropic managed),** the host is `claude.googleapis.com`. Project and workspace both become segments of the URL path, and the bearer token is an access token printed by gcloud:

```bash
curl https://claude.googleapis.com/v1/projects/$ANTHROPIC_GOOGLE_CLOUD_PROJECT/locations/global/workspaces/$ANTHROPIC_GOOGLE_CLOUD_WORKSPACE_ID/invoke/v1/models \
    -H 'anthropic-version: 2026-10-21' \
    -H "Authorization: Bearer $(gcloud auth application-default print-access-token)"
```

When porting a script between platforms, check three things. Both the direct API call and the Google Cloud call use an `Authorization: Bearer` header, but with different secrets: an Anthropic API key in one, a gcloud application-default token in the other. The AWS call replaces that header with request signing. Finally, the AWS request names its workspace in a header, while the Google Cloud request names it in the path before `/invoke/v1/models`.